Compaction, the beta Claude API feature that summarizes earlier conversation context server-side when input grows large, is available on a specific set of models:

- Fable 5, 5.1 and 5.2
- Mythos 5, 5.1 and 5.2
- Opus 4.6 and later
- Sonnet 4.6 and later

A model such as `claude-opus-5-6` falls within the Opus 4.6+ range and can be used with it.